The Account Transactions report from Xero serves as the register in the export fallback of the month-end-prep skill, part of Anthropic's Small Business plugin. It has a gap: unreconciled bank lines, meaning money that moved but has not been matched to a bill, invoice or spend/receive transaction, do not appear in it. The skill therefore tells Claude to ask the owner for the unreconciled count from the bank reconciliation screen as a third item, or to say in the close packet that the count was not available.